The `assistant` role in a Claude Messages API request isn't limited to text that Claude generated. A developer can write earlier `assistant` turns by hand, as in this Python SDK call:

```python
message = anthropic.Anthropic().messages.create(
    model="claude-opus-5-6",
    max_tokens=1024,
    messages=[
        {"role": "user", "content": "Hello, Claude"},
        {"role": "assistant", "content": "Hello!"},
        {"role": "user", "content": "Can you describe LLMs to me?"},
    ],
)
```

The last message is a special case. An `assistant` message in the final position is a prefill, meaning text that Claude continues, and whether the API accepts a prefill depends on the model.